**Log line `certificate renewal completed successfully`**

`certificate renewal completed successfully` is what the renewal log of a Claude Enterprise MCP tunnel shows when the setup component's server certificate was renewed. Other outcomes have their own wording. A certificate with more than 30 days remaining produces `not yet due for renewal; skipping`. Either `setup did not finish the change to a new CA` or `run init first` tells you to run setup and then try the renewal again. CA here stands for certificate authority.